`fastModePerSessionOptIn`, the Claude Code setting that starts each session with fast mode off, can be deployed across a whole organization. Owners on Team or Enterprise plans do this through server-managed settings.

```json
{
  "fastModePerSessionOptIn": true
}
```

Fast mode costs more per token than standard speed, and the setting is useful for controlling costs where users run multiple concurrent sessions. When managed settings set the key, `/fast on` works only in an interactive terminal session.